**No `registration_pending` error, so why look at those steps?**

*My Plugins API upload on Claude Platform lost its response. The version turned out to be stored, yet members can't use the plugin's skills. I never saw `registration_pending`.*

Those troubleshooting steps still apply. Registering a version's skills with claude.ai is what makes them usable by members, an upload that failed in another way can leave it incomplete, and no field shows whether it finished. Rule out the version's content scan and the plugin's installation settings first. If the plugin is not pinned, upload the same files again, which reruns registration and stores one more identical version. That version is normally served at once, and members can then lose the plugin. If it is pinned, upload the files as a new version and set `served_version_id` to that version.